**Multiple cache breakpoints: the reuse rule in Claude prompt caching**

Multiple cache breakpoints, each set with `cache_control` in the Claude Messages API, split a prompt into ordered segments. A change invalidates its own segment plus everything after it, and earlier segments remain valid. In the order tools, instructions, RAG (retrieval-augmented generation) documents, conversation, updating the documents keeps the first two segments reusable. Changing the conversation keeps the first three. One caution applies to models with preserved thinking: editing earlier content can produce a 400 error when thinking blocks are sent back, so changes during a conversation go in a new message.